Match-day commentary for an amateur rugby league is produced by two services, one on Claude Opus 5 with `{"type": "disabled"}` and one on Claude Sonnet 5.5 with `{"type": "between_tools"}`. The team has decided that up-front reasoning stays off in both. When `<thinking>` tags started leaking into the published text, a developer added "never reason out loud, skip all thinking" to the shared prompt.

That sentence works against its purpose. With thinking off, an instruction telling the model not to think raises the chance that internal tags appear in the text. This holds for Claude Opus 5 with thinking disabled and equally for Claude Sonnet 5.5 under `"between_tools"`. The line should be deleted from the prompt, leaving the `thinking` field to do the switching off. If the team can relax its decision, adaptive thinking at a lower effort level is the recommended fix.